After you run `claude purge` on a project, Claude Code has deleted that project's entry from `~/.claude.json`, yet older snapshots of `.claude.json` may still contain it. The purge skips two directories that are not scoped to a project, and it prints a warning about them as part of its deletion plan. Those directories, both under `~/.claude/`, are `shell-snapshots/` and `backups/`, and the old snapshots are in `backups/`.